**My Claude agent needs to find the right function in a big monorepo from a plain-English description. What do I embed the source files with, and how wide are the vectors?**

Anthropic has no embedding model of its own, so you need a provider such as Voyage AI by MongoDB. Its recommended model for code retrieval and agentic coding is `voyage-code-4`. By default, each vector it returns holds 1024 floating-point numbers. The model supports several output dimensions (256, 512 and 2048 besides the default), and so it generates Matryoshka embeddings: vectors with coarse-to-fine representations inside them, which can be shortened.

```python
import voyageai

vo = voyageai.Client()
snippets = ["def add(a, b):\n    return a + b"]
embd = vo.embed(snippets, model="voyage-code-4", input_type="document").embeddings
```

In this Python example, `embd[0]` has 1024 values. Embed the agent's searches with `input_type="query"`.